**Designing the UI copy for our agent. Will every Claude status note be of the "found X, now checking Y" kind?**

Not every one. Progress updates, shown in beta on the Messages API for models such as Claude Opus 5.5, normally cover what Claude found and what it does next, and sit just before a tool call. An interrupted response is the exception: when a response is cut off before it finishes, it can end with a progress update saying so.

If your app prints every thinking block that has text, that cut-off notice may be the last status line that the user sees. Design for it by leaving room for a final note that reports an interruption. A cut-off response can end that way but isn't promised to, so don't rely on the note as your only signal.